PDF Tools, a plugin in the Claude marketplace, includes URL-to-PDF workflows. It can fetch a PDF from an HTTP(S) URL and bring it to the user's local machine, and its listing says this includes cases where Claude's WebFetch is blocked. A downloaded PDF can be opened immediately in the plugin's viewer for filling, signing, page management, extraction or analysis.